**Q: token count from a Claude response, C#? searched the dll for `output_tokens`, zero hits**

Use `response.Usage.OutputTokens`. The empty search is expected, because the Claude API C# SDK stores snake_case wire field names (the names used in the API's JSON) differently inside `Anthropic.dll`, so `strings` does not surface them. A search for `stop_reason` comes up empty for the same reason.

C# properties are the PascalCase form of the wire name, so you can convert the name yourself:

```csharp
Console.WriteLine(response.Usage.OutputTokens); // output_tokens
Console.WriteLine(response.StopReason);         // stop_reason
```

Here `response` is the result of a Messages call. Skip further probing for the snake_case string: write the PascalCase property, compile, and a CS1061 error will tell you if the name is wrong.